# Decision guide: should you remove a plugin from a Claude Tag Bundle?

Update Bundle Plugins, part of the beta Claude Tag API for Claude Enterprise organizations (header `experimental-claude-tag-2026-10-21`), removes a plugin when you leave it out of the list you send. A Bundle is the set of instructions and access attached to Slack channels or workspaces. Consider four questions first.

**Might you want the plugin again?** Removal isn't always reversible. The API restores a plugin only when your organization has no restriction on changes and the plugin still satisfies the conditions for adding. Satisfying them can mean clearing its `not_available` or group settings, which may open it to more members. In that case, record the settings beforehand and reinstate them when every Bundle has the plugin back.

**Is your list current?** Anything missing from the request goes, including plugins you didn't know about. Someone may have edited the Bundle in claude.ai, which read-only mode allows. Someone may have connected a credential, after which claude.ai adds Anthropic's plugin for some services. Fetch the current list, merge it with yours, and drop only the intended plugin.

**Must the effect be immediate?** Sessions that begin after the update get the new list. A session that continues running might keep the removed plugin, and it gains nothing you add in the same request.

**Do you mean to remove everything?** Send an empty list:

```json
{"plugin_ids": []}
```

Go writes it as `[]string{}`, Java as `List.of()`, and the CLI as `--plugin-id '[]'`.